**A quick coding agent that sometimes heads the wrong way**

A team ships a code migration agent built on a fast Claude model. Most edits go well, but on tangled refactors the agent commits to a weak approach. Their workaround is to stop the run, paste the state into a stronger model, and copy its advice back.

The advisor tool on Claude Platform covers this pattern. It involves two roles: the executor, a faster model that does the work, and the advisor, a more capable model. The executor consults the advisor mid-generation, meaning while it is still producing its response, and gets either a plan or a course correction. For the migration agent, the fast model stays in the executor role and asks the advisor for a plan on a hard refactor, or for a correction partway through.